**Am I right that the `coding-agent` example in anthropics/terraform-provider-anthropic only sets up a skill, and that I can run it with AWS credentials?**

No on both counts. The `coding-agent` example, which is where the `backend-conventions` skill lives, creates a Claude Managed Agents agent together with MCP servers, a vault, a skill, a memory store and a custom tool. The skill is one of several pieces in that configuration.

For credentials, you need an API key or a profile for the workspace you are targeting. Among the Claude Managed Agents examples in the repository, the one that needs AWS credentials is `bedrock`. Like the other examples, `coding-agent` is a complete configuration that you can copy and run.